Before every prompt edit, the maintainer of a subtitle-translation tool pastes the old instructions into a file named `prompt_old_7.txt`, afraid that saving a change will destroy what worked last week.

Claude Managed Agents, currently in beta, already keeps that history. An agent there is a persisted, versioned config: model, system prompt, tools, MCP servers and skills. Any update that changes it produces a new version, and versions are immutable, so last week's instructions are not overwritten.

Sessions, the individual runs that reference the agent, pin to a version at the moment they are created. A feature film whose translation session began on Monday's version stays on it even if the maintainer edits the prompt on Tuesday. To run on an earlier version deliberately, the tool passes `{type: "agent", id, version}` as the `agent` when creating the session.